**No charge for the requested model on a follow-up turn**

A follow-up response may show a `fallback_message` entry in `usage.iterations`, no entry for the requested model and no `fallback` block. The requested model didn't run on that turn and wasn't billed. The request set `fallbacks` and went straight to the model that had answered after an earlier refusal, with the settings of that model's entry applied. Nothing guarantees the next turn goes the same way, so handle both outcomes. The Claude API's server-side fallback beta calls this sticky routing.